**The strategy is `clear_tool_uses_20250919`, so the beta header ends in that same date, right?**

No, the header carries its own date. Context editing on the Claude Messages API requires the beta header `context-management-2025-06-27`. The dated suffixes in `clear_tool_uses_20250919` (tool result clearing) and `clear_thinking_20251015` (thinking block clearing) belong to the strategy names and are not header values.

That one header is the required one for context editing, the server-side feature that clears specific content from conversation history before the prompt reaches Claude. Include it on `/v1/messages` requests that use `context_management`. Context editing is in beta on every model, so the requirement applies on newer models such as `claude-opus-5-6` too.